**I'm new to this. My Linked billing app's homepage is `https://www.example.com`. Which domain does the Claude Console treat as mine, and do I have to verify it again for each subdomain?**

Your app's domain is `example.com`. For Linked billing apps (Claude Platform OAuth, beta), a domain means the hostname with any leading `www.` dropped, and the app takes its domain from its homepage.

You prove control of a domain by adding a DNS TXT record that the Console gives you. After `example.com` is proven, the proof covers `example.com` and its subdomains, such as `auth.example.com`, so those need no proof of their own. A domain also remains proven once it has been proven.